When a task built on the Claude API is slow because its agent goes back to the model many times, the number of calls is the target. The application can fetch in advance what it already knows, return more on each call, handle some steps in code, or use programmatic tool calling. Larger result pages raise the input token count, and fetching ahead can postpone the first output a user sees. These changes belong to the group of latency levers called agent-loop efficiency.